**Briefing: Project tags for Claude Enterprise**

*The announcement.* Anthropic's Claude changelog announced that Project tags became generally available. The feature is for eligible Claude Enterprise organizations, and the changelog entry lists Claude as the product and Enterprise as the account type.

*What a tag is.* A tag attaches a code to work done in Claude. The code is meant to be one that the organization already uses, and Anthropic gives a charge code and a client-matter number as examples. Three kinds of things can carry a tag: projects, chats, and sessions.

*What tagging shows.* Once work is tagged, the organization can see most of the spend from those projects, chats, and sessions grouped by tag. There are two places to look, organization settings and the API. Anthropic's wording is "most of their spend," so the figure under a tag should be read as covering most of the cost of the tagged work, without a promise that it covers all of it.

*What general availability changes at first.* Eligible organizations have Project tags switched on automatically. Being on does not alter anything by itself, however. Nothing changes until an Owner selects Create tag, which is found in Organization settings > Organization > Tags. An eligible organization whose Owners have not taken that step will notice no difference from the release.